**Self-test with answers: Claude Code Analytics API**

Cover the answers and try each item first.

**1. Name the URL you would call to track Claude Code activity across an organization.**
`https://api.anthropic.com/v1/organizations/usage_report/claude_code`. It is the endpoint of the Claude Code Analytics Admin API, and it covers Claude Code usage, productivity metrics and developer activity.

**2. True or false: every service account key can call this endpoint.**
False. A service account key works only if it is scoped to the organization. The same condition applies to personal keys.

**3. Two colleagues each hold an organization-scoped personal key. Must the keys have identical permissions?**
No. A personal key has the permissions of its user, just as a service account key has those of its service account.

**4. A company's only organization is on the claude.ai Team plan. Can it use this API?**
It cannot. The Admin API isn't available to Team plan organizations, and these endpoints belong to the Admin API.

**5. The same company turns out to have a Claude Console organization too. What changes?**
It can use the Admin API with the Claude Console organization.

**6. A finance analyst asks which Claude model accounts for most Claude Code tokens. Can the API answer?**
Yes. Token usage is broken down by Claude model, and so are costs.

**7. Should the analyst present those costs as exact amounts?**
No. The API reports estimated costs, and a report built on them should say so.